**Pairing session: two engineers discuss a coding agent that outgrows its context**

**Priya:** Our agent calls tools for hours, and the history keeps getting close to the context window limit. Is the Claude API's threshold compaction meant for that?

**Tomás:** That is one of its two ideal cases: task-oriented prompts with a lot of follow-up work, often tool use, that might exceed the context window. The other case is multi-turn chat where users stay in one conversation for a long time. It's a beta feature that summarizes older context automatically at a token threshold.

**Priya:** So the point is to avoid hitting the limit.

**Tomás:** Partly. It extends the effective context length, and it also keeps the active context small. Response quality degrades as a conversation grows, so swapping older content for a concise summary helps there too.

**Priya:** Do I trim my `messages` list after a summary comes back?

**Tomás:** You append the response, including the `compaction` block that holds the summary. On the next request, the API automatically drops all content blocks before that block and continues from the summary.

**Priya:** Our Go service keeps `MaxTokens` low because tool calls are short.

**Tomás:** Revisit that setting, because the same limit caps the summary. Set it too low and the summary can be cut off or missing, with no error from the API. The parameter is `max_tokens` in the request, `MaxTokens` in Go and C#, and `maxTokens` in Java and PHP.